Missed events are the likely failure when a polling job assumes that everything on the Claude Platform Compliance API Activity Feed is indexed within the usual minute. A late-indexed record may surface after the job has already moved past the `created_at` range containing it, with a delay of as much as 2 business days. The remedy is to make consecutive ranges share at least 2 business days. This rule applies to `anthropic_access` and `cmek_preserve`, the activity types that Access Transparency uses to report Anthropic's human views and its preservation of content.